**Connection test says redirects are not followed. Fix?**

Put the server's final address in the entry's `url` field, including any trailing slash. For example, if your managed MCP server in Claude Desktop on 3P (a connector your organization deploys to users' devices) really answers at an address ending in `/mcp/`, write exactly that:

```json
{
  "name": "ticketing",
  "transport": "http",
  "url": "https://tickets.example.corp/mcp/"
}
```

Claude Desktop follows very few redirects from a managed server. Version 20.10192.0 or later follows an HTTP 307 or 308 redirect when the only change is a slash at the end of the address, and no other redirect from an `http` server. Earlier versions follow none.